`content_block_start` and `content_block_delta` are the two event types that a Python loop handles when it streams Claude's thinking summaries from the Claude API. The first announces a new block and reports its kind, such as `thinking` or `text`, in `event.content_block.type`. The second brings an increment of content in `event.delta`. With `stream` opened by `client.messages.stream`, the loop branches on `event.type`:

```python
for event in stream:
    match event.type:
        case "content_block_start":
            print(f"\n[{event.content_block.type}]")
        case "content_block_delta":
            delta = event.delta
```